# Who pays for Claude Tag work in Slack

Claude Tag lets people work with Claude in Slack. What Claude does in channels and group DMs is charged to the organization's **usage balance** and is not charged to individual seats. A Slack user can therefore work with Claude in a channel without holding a Claude seat. The **spend limit** is the monthly cap that the organization places on how much of the balance Claude Tag may use.

Billing depends on where the work happens:

| Work | Charged to | Capped by |
| :- | :- | :- |
| Channel work | Organization's usage balance | Spend limit, plus any per-channel limits |
| Group DM work | Organization's usage balance | Spend limit, plus the **Default spend limit**, applied to each group DM |
| One-to-one DM, sender has connected a Claude account | Sender's own seat | The seat's usual limits |
| One-to-one DM, sender hasn't connected a Claude account | Organization's usage balance | The limits for each member |

The third row sits outside the spend limit. A member with a connected account who messages Claude privately uses up their own seat's allowance, and the organization's monthly cap doesn't apply to that conversation.

Some activity is free. Claude reading a channel or group DM, deciding whether to reply, and giving a short reply from what it already knows are billed to no one and count toward no limit. This exemption doesn't extend to a working session that Claude starts from the channel, which is ordinary channel work and draws on the usage balance.